**Decision guide: which prompt cache setting for Claude Fable 5.2?**

Three settings are worth comparing on the Claude API: the 5-minute prompt cache, the 1-hour prompt cache, and the 5-minute cache kept warm by keep-alive requests, which re-read the unchanged prefix every 4 minutes with `max_tokens: 0`. Anthropic measured all three on an issue-triage job with Claude Fable 5.2 at `high` effort, which is that model's default on the Messages API.

| Pause pattern | 5-minute | 1-hour | Keep-alive |
| --- | --- | --- | --- |
| None (20 issues) | $2.18 | $2.66 | $2.23 |
| 10% of turns (20 issues) | $4.16 | $2.82 | $2.29 |
| Every turn, 6 minutes (20 issues) | $20.36 | $2.61 | $2.50 |
| 45 minutes (5 issues) | $1.43 | $0.53 | $0.65 |

Each figure is a mean cost per session. The last row uses a smaller job, so compare across a row and not down a column.

- **Requests run back to back:** the plain 5-minute cache was cheapest, and this was the only schedule in the table that it won.
- **A tenth of turns paused, or every turn paused 6 minutes:** keep-alive came out lowest.
- **Gaps of 45 minutes:** the 1-hour cache was cheapest.

The costs use Claude Fable 5.2's list prices per million tokens: $8 for input, $10 for a 5-minute cache write, $16 for a 1-hour cache write, $0.20 for a cache read and $40 for output. The 45-minute keep-alive figure leaves out two sessions that lost keep-alive requests to timeouts. Counting them lifts that mean to $0.73, which is $0.20 above the 1-hour setting.